The Taskrabbit MCP connector, listed on the Claude marketplace as Taskrabbit Booking Assistance, follows a set sequence when a service is available. Claude first guides the user through scoping questions, which serve to understand what the user needs and cover details such as room count and space type. According to the listing, Claude then surfaces accurate local pricing and connects the user with a booking link.